Picture a Slack channel where Claude was switched off through Claude Tag, and a Terraform resource for it that says nothing about on or off. The apply clears the stored `false`, so the channel inherits the setting. Unless the value that it inherits is also `false`, Claude comes on, and that includes the case where no settings level sets a value at all. The same holds for workspace resources. The fix is one explicit line inside `settings`:

```hcl
enabled = false
```

The Claude Tag API is in beta and limited to Claude Enterprise organizations.